Recruiting, onboarding, performance reviews, compensation analysis, and policy guidance are all covered by a group of Claude skills that an HR team can add in a single step. These saved task instructions then work in any chat, called with / plus the skill name, and they can be adjusted to match how the team runs its process. The package that delivers them is Claude's Human Resources plugin.